**`code-explorer`: purpose and focus**

`code-explorer` is an agent in Anthropic's Feature Development Plugin that deeply analyzes existing codebase features by tracing execution paths. It has five focus areas: entry points and call chains, data flow and transformations, architecture layers and patterns, dependencies and integrations, and implementation details. The `/feature-dev` workflow triggers it automatically in Phase 2 (Codebase Exploration), and it can be invoked manually when exploring code.